Strict tool inputs, produced for tools marked `strict: true` in Claude structured outputs, can present their properties in any order. JSON outputs offer more order but only partly: required properties keep the sequence of the schema's `properties`, while optional properties can, with most schemas, show up in any position. Values should be read by key and never by position.